The figure 16,000 is the recommended minimum output allowance when asking the Claude API to summarize a conversation with `"compaction": {"type": "summarize"}`. For a streamed request, raise it to 64,000 if effort is `xhigh`, and to the full output limit of the model if effort is `max`. These values go in `max_tokens` on the on-demand compaction request, under the `compact-2026-09-04` beta.